# Risk register: agent tokens and vault secrets on MCP calls

This register covers a self-hosted Claude Managed Agents deployment whose server sends agent identity tokens (short-lived JWTs naming an agent) to MCP servers, through an entry's `auth` or `agent_token_header` field.

**Risk 1: the token reaches an untrustworthy operator.** Possession is sufficient to act as the agent at the token's audience until expiry. *Control:* send tokens only to MCP servers whose operator you trust. The `urls` listed under each audience in the `agent_identity` settings restrict where the server sends one.

**Risk 2: a gateway hands the token downstream.** *Control:* the gateway calls every tool with a credential of its own and never passes the token on.

**Risk 3: the token surfaces in the session.** With either field, the server withholds the token from the model and from the worker running shell and file tools, and swaps a simple echo, such as one in an MCP tool's error message, for `[agent token removed]`. *Residual risk:* an MCP server can write the token into a tool result in pieces or in another encoding. The model reads that result, as can anyone with access to the session's events, the worker among them.

**Risk 4: a vault secret surfaces in the session.** The replacement does not apply. A secret stored in a vault remains in the tool result even after a simple echo.

**Risk 5: access outlives the decision to end it.** *Control:* remove the MCP entry from the agent or archive the agent, which stops further tokens. *Residual risk:* a token already sent is valid until its `exp`, by default 5 minutes at most, and its holder can act as the agent for that time.